**Worked example: writing and sending mail with the Superhuman Mail plugin for Claude**

Superhuman Mail is a plugin in the Claude marketplace that works with Gmail and Outlook. This example follows one user who has just joined a new team and needs to send an introduction.

She opens Claude and types a request taken from the plugin's listing: "draft an email introducing myself to the new team". The listing gives this prompt as its example of drafting emails in the user's voice and tone. A related feature, Auto Drafts, handles the reply side: it drafts responses in the user's own voice so that the user can answer faster.

Seven of the plugin's 24 listed tools deal with drafts and sending:

```
create_or_update_draft
get_draft
list_drafts
discard_draft
send_draft
get_draft_send_status
undo_send
```

Their names trace the life of a message. A draft is created or updated, fetched, listed with other drafts, discarded or sent, and the set also includes a tool for the status of a send and one named `undo_send`.

Once the introduction has gone out, the user can continue working from Claude. According to the listing, she can check Read Statuses, get reminders to follow up, add reusable Snippets and comment on emails with her team. She can also search her inboxes and calendars and schedule events, so arranging a first meeting with her new colleagues does not require leaving Claude.